# Worked example: matching five companies against the ZDR eligibility list

A platform built on Claude wants to offer zero data retention (ZDR) to its customers, known as end customers. It has downloaded Anthropic's eligibility list, a CSV file with a header row and the columns `legal_name` and `domains`. A company's domains are separated by semicolons, and some rows have none. The comparison takes place on the platform's own systems, so Anthropic receives no customer names for this check. All five companies are fictional and have direct agreements with the platform.

**Company A.** Its primary domain appears on the list, and the legal name in that row is the company that holds the agreement. It's eligible.

**Company B.** The domain matches, but the row names a different company from the one under agreement. Company B is not eligible through the list.

**Company C.** Only the legal name matches. It becomes eligible once the platform verifies that the listed company is the one with the agreement.

**Company D.** This subsidiary has no match, though its parent does. Every legal entity is checked separately, subsidiaries and government agencies included, and a parent's match extends to related entities only if Anthropic confirms that in writing.

**Company E.** Its contact signed up with a `gmail.com` address. Personal email domains are ignored, so the platform uses the company's primary domain. Neither that domain nor the name matches, which leaves it not eligible through the list.

For unmatched companies, the platform applies any criteria that Anthropic approved in writing, and it checks again when a new list version appears. For all five, it records the version ID, date and result. Companies A and C still need to be marked eligible, using that ID, and to have their traffic separated before ZDR is offered. They take no action themselves.